After connecting to a new Linux test server, Hana looks in her home directory there and finds none of the cloud credential files from her laptop. She had assumed the app would bring them along. She uses an SSH remote session in Claude Desktop on third-party (3P), where the Claude Code engine runs on the server and the interface stays on her laptop.

Nothing went wrong. Claude Desktop copies no AWS, Azure, or Google credential files to the host. For many credential kinds it passes the session's inference credential to the remote engine, so no file is needed. If the configured kind is a Google credentials file, the host must supply its own. In Claude Desktop 20.12914.0 or later, on a Linux or macOS host, Hana prepares it once, with a credentials file at the same place below her home directory as on the laptop.